**Using a plugin from the Claude tab while coding**

Ana, a web developer, added a plugin marketplace in the Claude tab of Claude Desktop and wants its plugins in her Code sessions too. Her teammate at another company says his don't carry over.

From Claude Desktop v20.12914.0 (2026-12-31), most plugins from marketplaces that users add in the Claude tab also ran in Code sessions on the computer. Two conditions prevent it: the managed key `userPluginMarketplacesEnabled` is `false`, or Claude Code's managed settings list allowed or blocked marketplaces. Those are the first things for the teammate's administrator to check.

Ana also finds that "Sync automatically" stays off for her marketplace. In the same release, `disableAutoUpdates` set to `true` kept that option off for marketplaces that users add in the Claude tab, and so did `disableNonessentialTelemetry`. Her company sets the first.